**Effort ranks ahead of model choice**

Effort, set through `output_config.effort`, is the first of the Claude API tradeoffs to test when cutting cost per completed task, and it is tested before model choice. If the current model exposes the parameter, run its effort levels against the project's eval, the set of test tasks with an outcome check, and read cost and quality at each level. A move to another model is considered only after that sweep is done.